Priya runs finance operations at a logistics company. Some employees there hold Standard seats on Claude Enterprise and others hold Premium seats, and she has been hunting through the admin settings for a button that moves everyone to the new pricing model.

Priya doesn't need to press anything. Anthropic is retiring the Standard and Premium seat types for Claude Enterprise and replacing both with a single Claude Enterprise seat, with usage billed at API sticker price. Anthropic performs the migration manually, and the seats flip from Standard or Premium to Claude Enterprise with no admin action required to trigger it. Some preparation is still recommended. Her admins should review spend limits before the migration, then check seat counts and any SCIM group mappings (identity provider groups mapped into Claude) after the flip. Users may not be able to access Claude while the migration runs.